Getting a `memstore_...` ID takes one SDK call. The ID identifies a new memory store, the public beta container in Claude Managed Agents for text that lasts between sessions. In Python the developer supplies a name and a description, then reads `store.id`:

```python
store = client.beta.memory_stores.create(name="User Preferences", description="Per-user preferences and project context.")
```

Spelling differs by language. Go developers call `client.Beta.MemoryStores.New(ctx, ...)`, while the TypeScript SDK uses camel case with `client.beta.memoryStores.create({...})`.